**`431` responses and the 256 KiB header ceiling**

A Claude apps gateway answers `431` when all of a request's headers together are over its header limit. That limit is 256 KiB unless an administrator has made it smaller, and `gateway.yaml` can't push it higher through the related key, since a larger number there changes nothing. To enforce a tighter cap, set `max_request_header_bytes` in the `limits` block. The key has no value by default.